**Keeping a dated trail of a matter**

To preserve a running record of what happens in a client engagement, Anthropic's employment-legal plugin gives every matter a log described as "Append-only event log. Most recent at top." The trail begins with a dated "Matter opened" entry. It notes that intake was completed, gives the slug and active status, and adds any early context worth keeping beyond `matter.md`, such as "Opened in response to inbound MSA draft from [counterparty]." The matter-workspace skill in the claude-for-legal repository names this file `history.md`.